An alerting job cares only about the firings that went wrong, and Claude Managed Agents (beta) can return just those for a given cron-scheduled deployment. The request names the deployment in `deployment_id` and sets `has_error=true` to keep the failures:

```
GET /v1/deployment_runs?deployment_id=...&has_error=true
```

Because the response is paginated, a long history can span more than one page. This endpoint's operation name is ListDeploymentRuns.